**How to find a skill's activity in the beta Analytics API**

The Claude API's beta organization Analytics reference spreads skill data over several types. These steps show which type answers which need.

1. **Start with the daily record.** `BetaAnalyticsSkillActivity` holds per-skill activity data for a given day.

2. **Choose a grouping dimension.** Skill activity can be grouped by any value of this type:

```
BetaAnalyticsSkillGroupBy = "product" or "rbac_group_id" or "user_id"
```

3. **Pick the object for the surface in question.** Each one covers a single skill on a given day:
   - `BetaAnalyticsSkillChatMetrics` for Claude.ai
   - `BetaAnalyticsSkillClaudeCodeMetrics` for Claude Code
   - `BetaAnalyticsSkillCoworkMetrics` for Cowork
   - `BetaAnalyticsSkillOfficeMetrics` for Office Agent, broken out by Office product

4. **Account for Chat and Cowork unified.** This is the name for Cowork's features inside claude.ai chat. In `BetaAnalyticsProductFilter`, the type that lists product surfaces, its value is `chat_cowork_unified`. Chat and Cowork usage by a member who has it turned on appears under that value, not under `chat` or `cowork`. Filtering on `chat_cowork_unified` is accepted only where Chat and Cowork unified is available.

5. **Read the unified skill object.** `BetaAnalyticsSkillChatCoworkUnifiedMetrics` records a skill's use in Chat and Cowork unified on one day. Its `chat` part holds use in chat conversations, and its `sessions` part holds use in Cowork sessions. Two companion objects describe use recorded while members had Chat and Cowork unified turned on: `BetaAnalyticsSkillChatCoworkUnifiedChatMetrics` for chat conversations and `BetaAnalyticsSkillChatCoworkUnifiedSessionsMetrics` for Cowork sessions.